`CCR_FORCE_BUNDLE` is a Claude Code environment variable that affects the `claude --cloud` command. Setting it to `1` forces that command to bundle your local repository and upload it. The variable requires feature-flag fetching, which some other Claude Code variables can turn off.

```bash
export CCR_FORCE_BUNDLE="1"
claude --cloud
```